Ingrid plans upgrades for a logistics company's tooling, and her team adopts new Model Context Protocol (MCP) versions slowly. She has pencilled in a hard cutoff exactly twelve months after three retiring features were first marked for removal.

The window may be longer than that. SEP-2577, a Final MCP proposal created on 2026-04-14, deprecated Roots (directory guidance for servers), Sampling (server requests for LLM completions) and Logging (structured log messages to clients). They stay fully functional in specification versions released within one year of the version that includes the proposal. Each of those later versions in turn supports the features for one year after its own release, which extends the migration window before full removal.

Ingrid should note one condition: the extension assumes the one-year-per-version support policy proposed in a separate SEP. She should check the current MCP specification and changelog before fixing dates.